# Annotated Trace: One Request with Programmatic Tool Calling

A user asks an application built on the Claude API which of its 60 warehouse sensors reported a temperature above 30 degrees last week. The application has a tool, `read_sensor`, that returns a week of readings for one sensor. With programmatic tool calling, Claude composes the calls into a script instead of passing each one through its own context.

| Step | Location | Event |
|---|---|---|
| 1 | Claude | Composes a script that loops over the 60 sensors |
| 2 | Code execution container | Starts running the script |
| 3 | Code execution container | Pauses when the script invokes `read_sensor` |
| 4 | Tool | Executes the call |
| 5 | Code execution container | Receives the readings in the running code |
| 6 | Code execution container | Keeps the sensor if any reading exceeds 30, then repeats steps 3 to 6 for the next one |
| 7 | Claude | Receives the final output, a short list of sensors |

**Step 5** is where this differs from standard tool use. The result is delivered to the code, and Claude's context does not receive it.

**Step 6** is ordinary control flow, a comparison inside a loop, with no reasoning turn between calls.

**Step 7** is the only point at which data returns to Claude, and it contains just what the script produced at the end.

This request meets both conditions for preferring programmatic tool calling to standard tool use. It chains many calls, and each intermediate result is large enough that it should be filtered before it reaches the context window. Either condition alone is a reason to use the feature.